**Billing documents for the Claude API and Console**

Anthropic issues two kinds of billing documents for Claude API and Console usage. Which kind an organization receives depends on how it pays.

*Usage invoices* go to organizations on a paid usage contract. Anthropic adds up what the account consumed across API calls, playground chats, and other services, and a single invoice from Stripe arrives at the end of every calendar month.

*Credit purchase receipts* go to organizations that use prepaid billing, in which usage credits are purchased ahead of use. Every credit purchase produces its own receipt. Purchases that auto-reload makes automatically are included, so a receipt can arrive even when nobody in the organization bought credits by hand.

The two documents therefore follow different rhythms. The usage invoice is tied to the calendar, while the receipt is tied to the act of buying credits.

Delivery is automatic. After each charge, Anthropic emails the invoice to the registered billing email address, and earlier ones can be located in that inbox by searching for the subject line "Your receipt from Anthropic."

An invoice carries a name, an address, and tax information, all taken from the organization's billing details as they stood when the invoice was issued. Once issued, an invoice can't be modified or corrected. Billing details are edited in Console Settings > Billing, and those edits show up only on future invoices.